**Connecting advisory tools without IT help**

No IT support is needed to get an advisor's tools linked to Claude, according to Anthropic. The process has three parts. First the advisor installs a plugin in Claude. Next comes the opening prompt, "Onboard me to Claude for Financial Advisors". Claude's guided setup then leads the advisor through the connections, and the choice of which tools to include stays with the advisor. The plugin installed in the first step is Claude for Financial Advisors.